Some model gateways take exactly the requests that the Claude API takes and authenticate callers with a single long-lived credential. To send model calls from a self-hosted Claude Managed Agents server to that kind of gateway, leave the inference provider alone: the default, `anthropic`, is the right choice. Environment variables do the work. The gateway's credential goes in `ANTHROPIC_API_KEY` or in `ANTHROPIC_AUTH_TOKEN`, and its address goes in `ANTHROPIC_BASE_URL`.